**Q: Our labor rate is in an environment variable and also in the rates file. My understanding is that Claude for Manufacturing goes with the variable. Correct?**

Correct. In this plugin a commercial rate comes by one of two routes: an `MFG_*` environment variable, which wins when it is set, or a confirmed rate in the `## Plant rates` file at `rates_path`. The `onboarding` skill tells Claude to check each variable by name first, without printing it. A rate found there is marked "set in environment" and is not asked for. Every rate not set in the environment is asked for once, in Step 10 of setup.